**Does a wildcard deny for `.env` hold up in the Claude Code sandbox on macOS?**

*I allow reads in my project folder but deny `**/.env`. I assumed the allow wins, and that a renamed file would slip through anyway.*

Neither assumption holds from Claude Code 2.1.236 (August 19, 2026) onward on macOS. That release changed the sandbox in three ways for wildcard read-deny rules like `**/.env`. First, the deny rule takes precedence even inside a region where reads are otherwise allowed. Second, when the pattern matches a directory, the rule covers what is inside that directory too. Third, renaming the denied file no longer gets around the rule. The change was described for the macOS sandbox specifically.